**What happens when a developer brings an API key to a managed laptop**

Nadia leads IT at a biotech startup. One scientist exports a personal key as `ANTHROPIC_API_KEY` before starting Claude Code in the terminal, and Nadia wants to know whether that session shows up in the OpenTelemetry collector set in the Enterprise Admin Console.

It depends on which key in the computer's managed settings names her organization. With the organization's ID in `allowedAdminConsoleOrgUUIDs`, a session that uses `ANTHROPIC_API_KEY`, `ANTHROPIC_AUTH_TOKEN`, or `apiKeyHelper` sends to the organization's collector. If the computer uses `forceLoginOrgUUID`, that session doesn't start.

Under `allowedAdminConsoleOrgUUIDs`, the scientist's session doesn't use the organization's connection, so it has no token to reuse. A collector that requires a token refuses its data unless Nadia sets an **OTLP headers helper script** and installs it on the computer.